The `try`/`except` block in the agent loop of the Claude Cookbook "Tool evaluation" notebook (September 10, 2025, Python, `claude-sonnet-4-6`) wraps each tool call. If the tool raises an exception, the loop turns it into text made of an error line plus the traceback:

```python
except Exception as e:
    tool_response = f"Error executing tool {tool_name}: {str(e)}\n"
    tool_response += traceback.format_exc()
```

That string, `tool_response`, goes back to the model as the tool result, in the same way a normal output would.